A Windows developer once added a hook that doubles the backslashes in shell commands before Claude Code runs them. After an update, most of those commands are refused. He also sees a new prompt when a command tries to move a desktop shortcut.

Claude Code 2.1.341 made both changes on Windows.

Bash now refuses most commands whose backslashes were doubled by a `PreToolUse` hook, the kind of hook that acts before a tool call. The fix is to remove such a hook. It hasn't been needed since version 2.1.340, and it can make `rm` delete the wrong files.

The prompt is a separate change. Bash commands on Windows now ask before they write, move or delete shortcuts (`.lnk` files) and system files, so he approves or declines each of those when asked.